# Worked example: fixing a Google Workspace false alarm at Doppel

Anthropic's case study on Doppel, a platform that stops phishing and other social engineering, describes one detection error and its repair.

**How email is normally judged.** Fast machine learning models screen every message first. Suspicious ones go to a small LLM that examines the content, the sender's behavior and authentication, links and attachments, and attacker infrastructure mapped in Doppel's Threat Graph. The verdict is malicious, spam, graymail or benign, with a plain-language explanation. For a malicious email, Doppel traces sender domains and links back to their origin and, where authorized, can request takedowns of related infrastructure.

**What went wrong.** Routine Google Workspace notifications were being flagged as malicious across customer mailboxes. The classifier was leaning too heavily on a mismatch between the sender and the name in the signature.

**The general repair procedure.** Doppel's self-healing loop works in this order:

1. An outside signal arrives, such as a customer's corrected verdict, an analyst's reclassified alert or a new threat vector.
2. Claude triages whether the gap is in threat understanding or in the pipeline.
3. For a gap in understanding, Claude diagnoses the miss and proposes a detection change.
4. A separate Claude validator checks that the change generalizes.
5. A change that holds up against the evals goes to a person for final sign-off, then carries through to Doppel's faster models.

**What happened here.** The loop proposed a change to the rubric, checked that it generalized and scored it against the evals. The patch was ready within hours of the initial miss, and the customer had to do nothing. That timing matches the case study's broader claim that Doppel now creates and tests fixes with Claude within hours of a miss, down from days, weeks or months.